**Streaming with `"default"` fallback. Can I tell who answered?**

*I request `claude-opus-5-5`. Need the real author for a "written by" label.*

Yes. An application that streams a Claude API response with server-side fallback (the beta feature that retries a classifier-refused request on another model) can identify the model that answered. Use that information for the label rather than the model you requested.

Guessing is unreliable with this setting:

```json
{ "fallbacks": "default" }
```

Under `"default"`, the refusal's category selects the model, and Anthropic sets that routing and can change it. Knowing the model doesn't tell you its settings, though: apart from `usage.speed`, the response doesn't report what an attempt resolved to. The feature is in beta on the Claude API and Claude Models on Google Cloud (Anthropic managed), with `server-side-fallback-2026-07-01`.